Working out the return on a Claude Code investment requires cost figures and productivity figures together, as each is one side of the equation. Telemetry should be switched on right away, and console output alone already offers basic insight, though real measurement calls for Prometheus dashboards and queries. For regular reviews, automated reports have Claude draw insights from the collected data. These four steps make up the conclusion of `claude_code_roi_full.md`, the ROI guide in the anthropics/claude-code-monitoring-guide repository.